On day one of building a wedding-planning assistant with Claude Opus 5.6, a developer drafts several prompt lines telling Claude how hard to reason, before running a single test. She also worries about sessions that start with color palettes and end with a 150-guest seating chart on a cached conversation.

The drafted lines can wait. With adaptive thinking, Claude decides per request whether to think, and by default it thinks as much as the request and the model's default effort call for. Effort is the setting that changes how often and how deeply Claude thinks. The default should stay in place until her own tests show too much or too little thinking.

The seating chart is a different matter. When the right depth changes partway through a cached conversation, per-message effort is the tool to use on Claude Platform.